**How a skill gets an agent to execute something in the shell**

An author who wants an agent to lint a project or process input data has two routes under the Agent Skills standard. If a published package already does the job, a single command line calling that package is enough, and it goes straight into the skill's instruction file, `SKILL.md`. If the logic is meant to be reused, the author writes an executable script and ships it with the skill in a directory named `scripts/`. The first route is called a one-off command, and the second is a bundled script.